Pinning Claude API inference to one specific region other than the United States isn't currently possible. A request to a Claude 4.6 or later model either stays in the US or is routed globally, and whichever it does, it draws on rate limits shared across all geos. Sending some calls each way therefore gives no separate allowance. Both points are current limitations of data residency, whose `inference_geo` parameter offers only `"us"` and `"global"`.